The `file` parameter of `client.files.upload()` is an example of a file upload parameter in the Anthropic Python SDK, and such parameters accept several forms. One is a `PathLike` object, for instance a `pathlib.Path`. Another is a three-part tuple ordered `(filename, content, content_type)`. A `BinaryIO` file-like object works as well. The first two forms appear below.

```python
from pathlib import Path
from anthropic import Anthropic

client = Anthropic()

client.files.upload(file=Path("/path/to/file"))
client.files.upload(file=("file.txt", b"my bytes", "text/plain"))
```